**The beta header for Set Connector Request Block**

Set Connector Request Block, the Claude API endpoint that blocks a directory connector for a Claude Enterprise organization, requires a beta header on every request:

```
anthropic-beta: ce-connectors-2026-09-16
```

A request that lacks the header returns `404`, exactly as if the endpoint did not exist. The header is required because the endpoint is part of the Connectors API, which is in beta.